**Q: I've got a couple of limit resets sitting unused on my Claude account. I'm taking a break from my paid plan for a few months, so I figured I'd just save them for when I come back. Good plan?**

Use them now instead. If you have unused limit resets when you cancel a Claude Pro, Max, or Ultra subscription, you should use them before the plan ends, because Anthropic can't guarantee they'll be available if you resubscribe. You do have some time: cancellation takes effect at the end of your current billing period, and the paid plan remains usable until then. That remaining stretch is your window for using the resets.